**The jurisdiction assumption in `demand-draft`**

The `demand-draft` skill, in the litigation-legal plugin of Anthropic's claude-for-legal repository, states a jurisdiction assumption. Its draft assumes the jurisdiction identified in the intake and the forum's applicable settlement-communication rule, which is FRE 408 in federal forums and the state equivalent otherwise. The skill notes that legal rules, deadlines, fee-shifting and statutory hooks vary materially by jurisdiction. It warns that the draft may not apply as written, and should be confirmed before sending, if the facts touch a different forum, a different counterparty's home state or a choice-of-law question.